A furniture maker's platform engineer keeps a list of "known good" releases to fall back on for the workshop's order-status assistant. Several entries predate this week's credential change.

Those entries need a second look. The assistant relies on an MCP tunnel in Claude Enterprise, deployed with Helm, and its connect token is kept in a Kubernetes Secret named by `tunnel.connectTokenSecret` in `values.yaml`. During the change, the engineer stored the new token in a new Secret and set its name there. An Owner has since revoked the old token.

From that point on, don't roll back to a revision that names an old Secret. Such a revision points the tunnel back at a revoked token. Going back to the old name was the right move only earlier, while the old token was still active and the new pods failed to become Ready.